**Q: One token for our Claude Enterprise MCP tunnel leaked, nothing else. At what point does that become the bigger "replace the tunnel" procedure?**

**A:** If no compromise case applies (no exposed private key, no connect token and setup token exposed together, no suspected intruder), use the leaked-token response. Two findings move you up to the full compromise response, which shuts the tunnel down and replaces it. The first is failing twice to revoke the leaked token. The second comes from checking the certificate authority (CA) fingerprint of each install: if the tunnel then still has a CA or a token that nobody can account for, treat the tunnel as compromised.